**Q: A Claude Security finding got marked resolved and nobody on my team remembers touching it. Doesn't a person always have to do that?**

No. In the Compliance API activity feed (`GET /v1/compliance/activities`), `claude_security_finding_updated` records a Claude Security finding being resolved or reopened, and the actor can be either a user or an automated Claude Security process. An automated process appears as a system actor whose `service` field names the process, so that field tells you what changed the finding.

Deletion has its own type. `claude_security_finding_deleted` records a finding being permanently deleted by a user. To investigate your resolved finding, filter on the update type and read the actor:

```
GET /v1/compliance/activities?activity_types[]=claude_security_finding_updated
```